The Tripadvisor plugin for Claude comes with a statement of when to use it. According to its listing, it should be invoked for user queries that involve hotel research, comparison, or rating checks. The listing adds one more case: gathering contextual data about a hotel's surroundings, with attractions and amenities given as the examples.